Writing a runbook for a courier company's helpdesk, a developer needs to explain why an add-on that the company owns can still be refused for Claude in Slack.

The refusal is `400` with `plugin_not_available` from Update Bundle Plugins in the Claude Tag API (beta, Claude Enterprise organizations only). That call adds plugins to a Bundle, the instructions and access attached to Slack channels or workspaces. Ownership is just one condition, and the runbook should include three more questions:

1. Is content scanning withholding the plugin?
2. Does any group of members have an installation setting of its own for it? A single group is enough to block it.
3. Has the organization switched skills off in claude.ai?

A yes to any of them stops the addition. The third has an exemption: plugins that Anthropic publishes for Claude Tag can be added even with skills off.